The `consistency` endpoint of the Access Transparency transparency log (beta, part of the Compliance API) can be called with curl. This command requests a proof that the latest signed checkpoint extends an earlier checkpoint of tree size 1180. It sends the key in `x-api-key` and sets `anthropic-version` to `2026-10-21`.

```bash
curl --fail-with-body -sS -G \
  "https://api.anthropic.com/v1/compliance/transparency_log/consistency" \
  --data-urlencode "from=1180" \
  -H "x-api-key: $ANTHROPIC_COMPLIANCE_ACCESS_KEY" \
  -H "anthropic-version: 2026-10-21"
```